A community theater's tool has Claude Opus 5.6 produce an annotated prompt book for a full play. The output stops and continues several times, and the developer's loop appends a fresh `assistant` entry to the history at every stop. The history now looks like several replies to one question.

In Resumable Messages, the Claude API beta enabled with the `resumption-2026-10-08` header, all those requests make up a single assistant turn, and `messages` should reflect that. The turn has one `assistant` message, placed at the end of `messages`. The first paused response that has complete blocks supplies its `content` for that message. At each later pause, the tool adds the new response's `content` to that same message instead of creating another. The token changes each time as well: `resumption.token` takes the token of the response that just paused, never an earlier one.